An M&A counsel has been hovering over cells in the diligence spreadsheet to read the contract language behind each answer. Now he plans to print the grid for a partner meeting and wonders whether those quotes will appear on paper.

They won't on their own. The Google Sheets spec of the tabular-review skill, in the corporate-legal plugin of Anthropic's claude-for-legal repository, puts source quotes in cell notes rather than comments. Its reasoning is that notes are persistent annotations, while comments are collaboration threads. Notes show on hover, and they export to `.xlsx` as comments. They are also per-cell and invisible in print. When the output will be printed or turned into a PDF, the spec therefore has Claude write the quotes into the `Flags` sheet too, so that they survive.